**Session create returns a 400 in Managed Agents. All I changed was the model override, which now has an effort level. Wrong place for it?**

The placement is right if `effort` sits inside the override's `model` object, which is how you run a Claude Managed Agents session at a specific effort level while overriding the model:

```json
{"id": "claude-opus-5-6", "effort": "high"}
```

Check the level itself next. The level strings are `low`, `medium`, `high`, `xhigh` and `max`, and a level that the overriding model doesn't support returns a 400 error. Choose a level that the model supports.

Deleting `effort` won't make the session inherit the agent's level. An override replaces the agent's `model` object in full, so a session whose override has no `effort` runs at that model's default effort level.